**Q: How do I tell whether a person or an agent owns a cloud session in the Claude Compliance API? And can it be both?**

Never both. A remote (cloud) session has one kind of owner, and two fields show which:

- **User-owned:** `user` is an object with `id` and `email_address`, and `agent_id` is `null`.
- **Agent-owned:** `user` is `null`, and `agent_id` holds an ID with the `cagt_` prefix. A Claude Tag session started by a Slack mention is an example.

Don't treat a missing email as a sign of agent ownership. On a user-owned session, `email_address` is `null` when that user is no longer a member of an organization your key can read, though `user` is still present. These endpoints serve Claude Enterprise organizations only, and coverage of some products is in beta.